Halima teaches an evening programming class and has built a Claude Code slash command that reads student code and comments on it. She wants to know what the command is able to touch if she sets nothing, and how to narrow that down.

The field that governs this is `allowed-tools`, written in the YAML frontmatter at the top of the command file. Its purpose is to restrict or specify which tools the command can use. It is optional, and when it is absent the command inherits the permissions of the conversation it runs in, as the plugin-dev plugin's frontmatter reference states. Since Halima's command only needs to look at files, she can name a single tool:

```yaml
allowed-tools: Read
```

Leaving the line out would return the command to the conversation's permissions.